**How do I pin a team to exactly one upstream in the Claude apps gateway, with no spillover anywhere else?**

Two conditions must hold in `gateway.yaml`. First, every upstream needs a `groups` list, the key that limits it to certain identity provider groups, so that none is open to all developers. Second, no other upstream may list any group that the team's developers belong to, so check overlapping memberships too.

This setup has two costs. The pinned team has no failover, since there is nowhere else for its requests to go. And because no upstream is open, requests from developers who are in none of the listed groups fail with a `400`. The `groups` key requires Claude Code v2.1.314 or later on every gateway replica.